Outgoing JSON and the objects built from responses need no adjustment for enum handling when PHP code moves to v1 of the Claude PHP SDK (Claude API version `2026-10-21`). Neither is altered by the v1 rule that an enum case you pass is read back as its value. That rule shows up when you read a property you set through `with()` or a setter like `withAllowedCallers()`.